A shopper furnishing a guest room tells the store's assistant she wants the pillowcase set in king size and in blush. The set comes in king, and it comes in blush, but the store has never listed the two together. What should she hear?

Anthropic's commerce-agents repository settles this with one rule for products with options: only the variants listed exist. A variant is one purchasable combination of option values, returned as a row inside its family's details. If the king/blush row is absent, the product is not sold in king/blush. The shopping agent says so and offers the nearest listed variant. For the team building the backend, this means listing a row for every combination the store sells, because a missing row is read as a combination that is not sold.